Setting `thinking.display` to `"updates"` on the Claude Messages API (beta `thinking-display-updates-2026-08-18`) changes which thinking blocks carry text. Progress updates, the notes Claude writes between tool calls, are filled in, while the blocks that hold reasoning stay empty. Without the setting, a progress update's thinking block comes back empty by default, and an app that renders only text blocks appears silent. This applies to models that support progress updates, such as Claude Sonnet 5.6.